**Q: So my Zoom virtual camera sends frames from a background thread. When sending stops and later starts again, how should I handle that thread?**

Use a flag that both callbacks control. The Zoom plugin's Windows Meeting SDK guide handles stop and restart of a virtual video source with a member named `running_`. When the SDK calls `onStopSend()`, the flag becomes false, which signals the sending thread to stop. When `onStartSend()` is called, the flag becomes true and a new detached thread runs the send loop, named `SendLoop()` in the guide's pattern.

```cpp
void onStopSend() override {
    running_ = false;  // Signal thread to stop
}

void onStartSend() override {
    running_ = true;   // Signal thread to start
    std::thread([this]() { SendLoop(); }).detach();
}
```